**Letting Anthropic manage an agent's credentials**

Suppose an agent built with Claude Managed Agents (beta) needs an MCP credential, plus a secret that has to appear in its outbound requests. Anthropic can manage both for the developer. The platform accepts the first as an MCP credential and the second as an `environment_variable` credential, and it stores the two kinds in the same type of container. That container is called a vault.